**Q: Java shop, with some Ruby and C# on the side. Which Claude SDKs ship the middleware that retries refusals on another model?**

All three of yours do. The feature is called client-side fallback, it's in beta, and seven Claude SDKs include it: Java, Ruby, C#, Python, TypeScript, Go and PHP. The basic usage follows one pattern: add the middleware to the client along with your list of fallback models, then call the SDK's beta Messages method. In Python the class is `BetaRefusalFallbackMiddleware`. Names, options and some behavior differ by language, so don't assume that the Python spelling carries over to Java, Ruby or C#; check the names for each SDK that you use.